**Q: Inside my TypeScript `tools/call` handler, how can I tell whether this particular call supports file uploads?**

Read the client capabilities from `ctx.mcpReq.envelope`. Anthropic's sample for the experimental `io.modelcontextprotocol/files` extension, run with `@modelcontextprotocol/server` 2.4.0, does it this way:

```ts
const FILES = "io.modelcontextprotocol/files";
const envelope = (ctx.mcpReq.envelope ?? {}) as Record<string, any>;
const isNew = envelope["io.modelcontextprotocol/protocolVersion"] >= "2026-07-28";
const settings = envelope["io.modelcontextprotocol/clientCapabilities"]?.extensions?.[FILES] ?? {};
const declared = !isNew || "revision" in settings ? {} : settings;
```

Two cases make the sample treat a call as declaring neither upload nor download. One is a protocol version older than `"2026-07-28"`. The other is a `revision` field in the extension's settings, because the sample server knows no `revision`. Otherwise `declared` holds the settings, and the sample checks `declared.upload` before it asks Claude for a file.